**Reader letter: turning scanned manuals into one long handbook**

*We have 300,000 words of maintenance notes plus scanned diagrams, and we want Claude Sonnet 5.5 to produce a handbook of perhaps 200,000 tokens. Is that feasible?*

Start with the input. Claude Sonnet 5.5 accepts text and images and replies in text, so the diagrams can go in, though none will come out as pictures. Its context window is 1M tokens. Estimate with the current tokenizer, introduced with Claude Opus 4.7, under which 1M tokens is roughly 555k words or 2.5M Unicode characters. Your notes come to about 540,000 tokens before the images are counted. The ratio of about 750k words per 1M tokens describes models before that tokenizer and would understate your count.

Output is the tighter constraint. The synchronous Messages API stops at 128K tokens for Claude Sonnet 5.5, well short of your handbook. The Message Batches API lifts the ceiling to 300K output tokens, as a beta feature that requires this beta header:

```
output-300k-2026-03-24
```

Batching also lowers the bill. Batch API requests get 50% off both directions, so $2 input becomes $1 and $10 output becomes $5 per million tokens. Your text would cost about $0.54 to send, and a 200,000-token handbook $1.00 to generate.

If the job's code needs to check the model's limits and capabilities, it can query them programmatically with the Models API.